A local historian, Gabriel, has transcribed decades of town council minutes. He wants to hand a model a very large batch at once and receive a long written account, so he needs to know how much fits in and how much can come out.

Claude Opus 5.5 has a 1M token context window by default. The context window is the amount of text, measured in tokens, that the model can work with at once. Its maximum output is 128K tokens, which caps the length of what it writes back. Gabriel sizes his batch against the first number and his requested account against the second. The model also has always-on adaptive thinking. Thinking can't be turned off on Claude Opus 5.5, so he leaves out the `thinking` field and uses `effort` to set its depth.